**Worked example: sorting operations with the Feature Factory's risk tiers**

Twilio Director of Product Michael Carpenter defined four risk tiers for the Feature Factory, the development system he built with Claude Code. Consider a run that involves the six operations below, each classified by his definitions.

| Operation | Tier | Treatment |
|---|---|---|
| Read logs or check a status | One | Fully autonomous, as a read-only query |
| Send a rate-limited test SMS | Two | Controlled with guardrails |
| Purchase a phone number | Three | Human approval required |
| Configure a webhook | Three | Human approval required |
| Deploy code | Three | Human approval required |
| Delete a resource | Four | Never autonomous |

Force-pushing and skipping hooks also belong to tier four. In this run, the agent reads logs by itself and sends the test SMS within its guardrails. It needs a person's approval to buy the number, configure the webhook or deploy, and it does not delete the resource on its own.

Carpenter said that every tool, every operation and every decision over the next 90 days passed through the model. When chaos validation later tested whether the system would recommend operations that trigger billable API activity, the tiers caught it, because the architecture encoded the principle that operations with financial consequences require human approval. He summarized this as "Trust is architectural, not accidental."

Supervision of the pipeline itself loosened over time. Day one had human approval gates after every pipeline phase, or six interruptions per feature. By day 45 the system ran headless, with no human in the loop, real phone calls and real validation. Carpenter put the cost of that transition at 23 design decisions and 40 days.